Priya administers her company's Claude organization. Several Slack channels are already set up for Claude Tag, and one engineering channel needs different settings from the ones it was given at launch. She wants a script to make the change so that it can be repeated and reviewed.

The Claude API has a beta endpoint for this job, called Update Slack Channel. It changes the Claude Tag settings that a Slack channel stores. The method is POST, and the path ends with the channel's identifier:

```
POST /v1/organizations/claude_tag/slack_channels/{id}
```

Her script sends the request to `https://api.anthropic.com`, puts the channel's `slch_` identifier in place of `{id}`, and lists the changes in a `settings` object in the JSON body. Settings that she leaves out stay as they are. The endpoint doesn't apply to group direct messages, which take no settings and return 400.